**`client.messages.stream` in the orchestration-mode main loop**

`client.messages.stream` makes every main-loop request in the Claude API orchestration-mode example (Anthropic Python SDK), and `stream.get_final_message()` supplies the complete reply. The model is `claude-opus-5-6`, `EFFORT` is `"xhigh"` and `REQUEST_TIMEOUT_SECONDS` is 600. The tools are the subagent fan-out tool and bash. `SYSTEM_PROMPT` is identical for the entire session, mode on or off; mode changes arrive as mid-conversation system messages in `messages`, on models and platforms that support them.

```python
with client.messages.stream(
    model=self.model,
    max_tokens=64000,
    system=SYSTEM_PROMPT,  # static for the whole session
    output_config={"effort": EFFORT},
    tools=[WORKFLOW_TOOL, BASH_TOOL],
    messages=self.messages,
    timeout=REQUEST_TIMEOUT_SECONDS,
) as stream:
    response = stream.get_final_message()
```